Enterprise Frontier Safeguards (EFS) and zero data retention (ZDR) on Amazon Bedrock need the account link to begin in AWS. The standard steps in Anthropic's Verification Portal, where cloud accounts are normally linked to an Anthropic organization, don't apply to either one. If the ZDR is for your company's own use, ask your Anthropic account team how to start.